Getting an answer from Claude onto the console takes two steps in Python: send the request, then pick the text out of the reply. The request names a model, sets a token limit and lists the conversation as role/content dictionaries. The reply is a list of blocks, so the code tests each block's type before it reads any text.

```python
response = client.messages.create(
    model="claude-opus-5-6",
    max_tokens=16000,
    messages=[{"role": "user", "content": "How do I read a JSON file?"}],
)
for block in response.content:
    if block.type == "text":
        print(block.text)
```

Here `client` is an `anthropic.Anthropic()` instance, and `client.messages.create` is the Anthropic Python SDK's Messages API method.